**Structured outputs on the Claude API: which parameter?**

Use `output_config.format`, meaning the `format` field inside `output_config`. Structured Outputs is the Claude API feature that enforces a schema, which is a definition of the shape that the output has to take. If you need every response to fit a fixed layout, such as a product record for your catalog, `output_config.format` is where the feature is used. Two more terms come with it: grammar compilation and caching. Structured Outputs involves compiling a grammar and caching it, so read up on both alongside schema enforcement when you adopt the feature.